**Finding out which credentials a Claude Tag Bundle holds**

To see the credentials held by a particular Claude Tag Bundle, send a GET request to that Bundle's `credentials` path under the organization's `claude_tag` routes on the Claude API:

```
GET /v1/organizations/claude_tag/bundles/{bundle_id}/credentials
```

This operation is called List Bundle Credentials, and it belongs to the beta API. Each request covers a single Bundle, the one whose ID appears in the path, and the result comes back as a paginated list with no secrets in it.